**Q: Block essential telemetry is off for our org, so Anthropic still gets crash reports from Claude Desktop even with "Keep only your organization ID and restrictions on disk" enabled, yes?**

No. With that Enterprise Admin Console switch on, Claude Desktop sends no crash reports to Anthropic from the first launch after a device trims its saved configuration copy, even while **Block essential telemetry** is off. For support, you then have to collect logs from the affected devices yourself.

An app that's already running continues sending crash reports until it relaunches. Other data isn't stopped either: error stack traces and performance timings still leave the device while **Block essential telemetry** is off. Releases before 2.7032.0 ignore the keep-only switch.